**Q: A senior dev told me that a Claude model without a Go constant isn't supported by the SDK yet, so we should stay on one that has a constant. True?**

That belief is mistaken. In the Claude API Go SDK, a plain string id such as `"claude-opus-5-6"` works for every Claude model on every SDK version.

The typed `anthropic.ModelClaude*` constants trail behind model launches. A particular release may include constants only for previous-generation models, so choosing from that set can leave you on an older model. Whether a constant exists is no reason to select a model. Decide which model you want, then write its id as a string:

```go
Model: "claude-opus-5-6",
```